**Q: Help, I've been paying for Claude Pro on the web, and today my account says I'm on the free plan. What happened to my subscription?**

Two things are worth checking when a paid Claude Pro, Max, or Ultra plan shows as free.

The first is your login. You may be signed in with a different email than the one you used to create the paid account, so try signing in with any alternative emails you might have used.

The second is your payment. If your payment method failed, the account may have been downgraded. Open Settings > Billing to confirm your recent payment status, and update your payment method or billing details there if needed.